**I'm not sure my organization has token streaming turned on for Claude Managed Agents. I assume the assistant-ui spreadsheet analyst still runs without it?**

Yes, it does. Token previews, requested through `event_deltas`, are part of the 2026-07-01 Managed Agents update, and they are gated per organization. The assistant-ui quickstart in the anthropics/claude-quickstarts repository can do without them because previews are best-effort and never persisted. The complete `agent.message` event arrives in either case. An organization without the streaming gate runs the same code path as one that has it, and everything still works. The visible difference is that each reply appears whole instead of streaming in fragment by fragment.